How long can a team count on an Opus model with Active (legacy) status before it might be retired? For the one released on July 24, 2026, the answer is at least until July 24, 2027, because it will not be retired before that date. This commitment covers Claude Opus 5 (`claude-opus-5` on the Claude API), whose users should still consider migrating to Claude Opus 5.6.